The Primary Owner is the role that a university's organization designates to be in charge of Claude for Education accounts. Claude for Education is Anthropic's commercial product for university partnerships. The Primary Owner manages each user's account together with all of the data associated with it, so control of that data sits with the university's designated role.